Anthropic and Material's survey for the 2026 State of AI Agents Report recorded organizations' plans as well as their current deployments. It found that 81% planned to tackle more complex AI agent use cases in 2026, including 39% developing agents for multi-step processes and 29% deploying them for cross-functional projects. These were stated plans, published by Anthropic on December 9, 2025, from a survey of over 500 technical leaders.